Writing tests for a youth soccer league's registration site, a developer feeds the login code a properly signed token that was issued to the league's staging app. Production accepts it, and so the test fails.

A valid signature is only the start for a Sign in with Claude ID token (Sign in with Claude is a Beta Service). The back end rejects the token unless all four hold:

- `aud` is the app's client ID.
- `iss` is `https://identity.anthropic.com/users`.
- `exp` is in the future.
- `nonce` matches the random value stored when this sign-in started.

Most JWT libraries check the signature and `exp`. Many check `iss` and `aud` only when given the expected values, which explains the staging token slipping through, so the developer passes both. The `nonce` comparison belongs in the site's own code.